**Q: I'm fairly new to crypto accounting and a bit confused. A few tokens in my TRES Finance wallets clearly have a balance, but there's no cost basis for them at all. What's usually going on there?**

According to the tres-cost-basis skill in the TRES Finance plugin for Claude Code, there are three usual explanations: the asset is missing fiat values (prices for its transactions), it has no transactions, or it is an unverified or spam asset. The skill tells Claude to list these assets separately, under a clear heading such as "Assets without cost basis data:". Each row shows the Asset, Wallet and Holdings, plus a note on the likely cause, such as a spam token, an NFT or missing fiat.